A bar's jukebox assistant lets patrons say things like "skip this, queue two jazz tracks, and turn it down." The speaker's controller handles one command at a time, yet a single reply from Claude Opus 5.6 sometimes holds three. The developer runs the first and discards the others.

Those replies are parallel tool use, the default in the Messages API: Claude might call several tools in one response, each as its own `tool_use` block. The setting that turns it off is `disable_parallel_tool_use: true`, and it goes inside the `tool_choice` object rather than at the top level of the request:

```json
{
  "tool_choice": { "type": "auto", "disable_parallel_tool_use": true }
}
```

With the `auto` type, each response now has at most one tool call. "At most" includes zero, so the jukebox code still handles replies that contain no `tool_use` block.